Four rows of $864, $500, $300 and $150 in a Claude Enterprise cost report by project and project tag (beta) should correspond to a $1,814 total. To get the figure to compare against, resend the same Usage and Cost Analytics API request without its project and project tag group-by values, which yields one row for the whole range. The field to add up is `amount`, taken from all rows on all pages. Expect agreement except for rounding in the last few decimal places.